**Least-privilege network access for Claude Managed Agents**

Locking down a production agent's network takes two separate controls. The `web_fetch` and `web_search` tools execute on Anthropic's servers, outside the sandbox, so their reach is narrowed by giving each tool `allowed_domains` or `blocked_domains`. Sandbox traffic is governed elsewhere: the `limited` mode, recommended for production, admits only `allowed_hosts` (bare hostnames or `*.wildcard`, never a scheme) and leaves `allow_package_managers` and `allow_mcp_servers` false unless you turn them on. Without it, the default `unrestricted` mode allows all outbound traffic except a safety blocklist. Both modes are values of an environment's `config.networking` in Claude Managed Agents.